Before each council briefing, a communications officer named Derek asks Claude for an outline, then pastes it into presentation software and lays out every page himself. He would like Claude to produce the deck, and a matching flyer too.

In Claude for Government, two Config page settings cover this: **Design in Claude Desktop** and **Slides in Claude Desktop**. Release 2026.11.17.1 added them, in beta, to let members make designs and slide decks with Claude.

Both are off by default, so Derek needs an administrator to turn them on. They are two separate settings, so he should ask for Slides for the deck and Design for the flyer. Release 2026.11.24.1 changed the **Config** page to show the two together in an **Artifact types** group under **Product availability**.